The multi-agent-swarm plugin's launch command closes its interactive setup with five steps, which begin after the task details for every agent have been collected. Claude is told to ask for the project name, generate the task list in the proper format, save it to `.daisy/swarm/tasks.md`, show the user the file path, and proceed with the launch using the generated task list. The command is a Claude Code slash command given as an example in the command-development skill of Anthropic's plugin-dev plugin.